**Q: I wrote my own retry for refused Claude API requests, with no middleware. The original has `speed: "fast"`. Do I copy that field over, and does changing it affect my credit token?**

Delete `speed` from the retry when you want standard speed. Keep it only if you have fast mode on the fallback model, and in that case also send any beta that fast mode needs there.

For the credit token, whose validity depends on certain fields matching between the refused request and the retry, the direction of the change matters. Removing `speed` leaves the token valid. Adding `speed` does not keep it valid. So going from a refused fast request to a standard retry is safe for the token, while adding the field on the retry is not.